Amara, a paralegal, reviews vendor contracts against a twelve-point checklist that her firm has refined over the years. Claude reviews the contracts she gives it, but unless she restates the checklist each time, the review doesn't follow her firm's order.

Her need is about process, so the right tool is a skill: written instructions that Claude loads when a task calls for them. A skill is the choice when you want Claude to follow your process or do a task a particular way. A contract checklist is a typical case, as are a release-note format and a weekly report.

An MCP connector solves a different problem, which is giving Claude access to a tool or data source. Amara writes the checklist as a skill and adds it from **Customize** in the sidebar of claude.ai or the Claude desktop app.